Tempted to edit the state file by hand, a contractor for a laundromat-loyalty app stares at "Cannot tell whether the resource exists" from `terraform apply`. The configuration manages a federation issuer and its rules.

Terraform stopped and kept the resources in state. The Anthropic Terraform provider raises this error on the Claude API because the API answers "not found" for service accounts, workspace service accounts and federation resources when the federation profile or login lacks admin permission.

The fix is to give the provider block that manages those resources a credential with `org:admin`, meaning a federation profile whose rule has that scope or a login made with `--scope org:admin`, and then run the command again:

```hcl
provider "anthropic" {
  organization_id = "00000000-0000-0000-0000-000000000000"
  profile         = "org-admin"
}
```

The scope alone isn't enough. The credential's user or service account must also hold the admin organization role.